**Briefing: the Cloud SQL PostgreSQL plugin**

Cloud SQL PostgreSQL is a plugin in the Claude plugin marketplace on claude.com. Its listing is at https://claude.com/marketplace/plugins/cloud-sql-postgresql, and it describes the plugin in one sentence: "Create, connect, and interact with a Cloud SQL for PostgreSQL database and data."

*Purpose.* That sentence names three activities. The plugin is used to create a Cloud SQL for PostgreSQL database, to connect to such a database, and to interact with the database and the data it holds.

*Names.* Two similar names are involved. "Cloud SQL PostgreSQL" is the title of the plugin, while "Cloud SQL for PostgreSQL," with the word "for," is the kind of database the plugin works with. In the web address, the plugin's name appears in lowercase with hyphens, as `cloud-sql-postgresql`.

*Status.* The marketplace displays the label "Anthropic verified" with the plugin's title.

*Adoption.* The listing shows an install count, which stood at 2,520 when this briefing was written. That figure is a snapshot of the number displayed on the marketplace page at one moment.